**History helpers in Anthropic's async tool loop tutorial (Python)**

Two helpers, `add_response` and `add_results`, make up the history layer of Anthropic's Python loop for Claude async tools on the Messages API. The first appends a response from Claude to `messages`. The second stores `tool_result` blocks there. Each follows the async tools rules for sending a late result, meaning the final result of a background call that was first answered as running.

```python
def add_response(content: list[ContentBlock]) -> None:
    if content:
        messages.append({"role": "assistant", "content": content})
        last_results.clear()


def add_results(results: list[ToolResultBlockParam]) -> None:
    if last_results:
        messages.pop()
    for result in results:
        last_results[result["tool_use_id"]] = result
    messages.append({"role": "user", "content": list(last_results.values())})
```